**Where each field goes in a prompt hook's response**

Blocking a prompt and explaining why takes two top-level keys, `decision` and `reason`. Adding context, setting a session title, and suppressing the original prompt happen one level down, next to the event name. That is the layout Claude Code expects from a `UserPromptSubmit` hook, and the nested object is called `hookSpecificOutput`:

```json
{"decision": "block", "reason": "Explanation for decision", "hookSpecificOutput": {"hookEventName": "UserPromptSubmit", "additionalContext": "My additional context here", "sessionTitle": "My session title", "suppressOriginalPrompt": true}}
```